A museum audio-guide service calls Claude on Amazon Bedrock with a model ID that keeps requests inside one geography. Planning an upgrade to Claude Opus 5.6, the developer intends to keep the first part of the existing ID and swap only the model name after it.

That first part is the prefix, and it controls routing. The Claude Opus 5.6 ID for the `bedrock-runtime` endpoint is `global.anthropic.claude-opus-5-6`, where `global` lets AWS route requests worldwide. Holding requests within a single geography takes that geography's prefix instead.

Reusing the old prefix is not guaranteed to work, because Claude Opus 5.6 might not take it. Before switching, the developer should check which prefixes Claude Opus 5.6 accepts and confirm that the service's geography is among them.